The iOS Simulator pane in Claude Code Desktop, a public beta view of your app running in Apple's iOS Simulator, has three base requirements to meet before you start a session:

* Claude Desktop v1.24012.0 or later
* A Mac with macOS 15 or later
* Xcode with the iOS platform installed

Xcode is on the list because the pane relies on Apple's simulator tooling, which the desktop app doesn't include, and Xcode with the iOS platform provides the simulator devices.